An academic advisor named Tomás is deciding whether to recommend a lesson on responsible AI use to his advisees, and he wants to know what they would actually be able to do afterward.

Lesson 5 of Claude Academy's AI Fluency for Students, "Being the human in the loop," lists four learning goals. By the end, learners should be able to:

1. Understand what it means to be "the human in the loop" in AI interactions.
2. Create a personal AI collaboration policy that reflects their values.
3. Develop guidelines for responsible AI use in their academic and professional life.
4. Build a framework for continued growth in AI Fluency.

Tomás can match these against what his students need. Those worried about coursework and internships will find the third goal relevant, while those who want written rules for themselves will get them from the second.